# Connecting a Platform's EFS Bucket with the Admin API

A company that offers Enterprise Frontier Safeguards (EFS) to its customers on Claude Platform connects a storage bucket in step 3 of its setup and creates the workspace that has EFS on in step 4. Both steps can be done through the Admin API. They follow the Admin API steps for customer-owned storage, with a few settings particular to this case.

The first question is whether the steps apply at all. How they are carried out depends on who holds the encryption key and the bucket, which is why the company chooses that path before setup begins. If every customer holds its own key and bucket, the company omits steps 3 and 4.

The second question is authentication. The credential to use is one from "Authenticate your requests." The credential for onboarding calls is the wrong one for these two steps.

Within step 3, two settings differ from a plain run through the storage steps:

| Action | Setting for step 3 |
| --- | --- |
| Registering the bucket | Leave out the user profile ID. |
| Creating and validating a customer-managed key (only if one is used) | Stop before the attach step. |

The user profile ID matters in a second place, and the two uses are easy to confuse. The bucket registration is sent without one. Requests that do carry a user profile ID, however, yield Safety Cases for the company only when it has a bucket that can receive Transcripts and Safety Cases. A Transcript is a readable copy of prompts and responses. A company without such a bucket gets no Safety Cases for those requests.

These steps cover Claude Platform. Amazon Bedrock has a separate procedure for offering EFS.